Where does the processing happen, and on what material? For one plugin in the Claude marketplace, the listing answers both questions at once: all of it runs on the user's machine, and it operates on files the user provides. That plugin is ZSky, which finishes existing images in Claude, for example as thumbnails or ad sets.